**Q: I have one huge project and one vague idea I can't fully define. Should I write both requests to Claude Tag the usual way?**

Each calls for an adjustment. For the big, complex project that needs planning, ask Claude Tag to propose an outline of its plan first. The two of you can then align on an approach before it starts the work.

For the vague idea, tell Claude outright that the work is exploratory or ambiguous. Give it the question you are trying to answer and explain why it matters. Then leave room for Claude to suggest a few directions before deciding how to execute.